Only a channel can store a Claude Tag reply mode (the setting for how Claude takes part in a Slack channel), and no settings level passes one on. Asking where the mode comes from therefore points to the channel itself if it has one stored. If none is stored and the read uses `include_inherited=true`, the answer is `default`. The public beta Anthropic Terraform provider exposes this as `sources.reply_mode` on the `anthropic_beta_claude_tag_slack_channel` data source.

```text
mode stored on the channel              -> the channel
no stored mode, include_inherited=true  -> default
```